A developer building a warehouse-alert agent wants to clean up after weeks of test runs. The agent calls an MCP server as itself, and she wonders whether old conversations vanish automatically once a run is over.

They don't. She is using workload authorization grants (WAG), the by-request beta on the Claude API that lets an agent in Claude Managed Agents reach an OAuth-protected MCP server with no stored secret. Managed Agents sessions are stateful resources, and a session's transcript stays until she deletes it. Her cleanup routine therefore needs an explicit deletion step.

The feature is also not eligible for zero data retention (ZDR). One exception exists: self-hosted Managed Agents under Legacy ZDR. Having no token to store under WAG is a matter of authentication, and she should treat transcript deletion as a separate task.